**What's the sequence for using our own AWS KMS key with a workspace?**

*I have the key's ARN and want to wire it to a Claude Platform workspace from Python.*

The feature is customer-managed encryption keys (CMEK), and the Admin API calls your key an external key. Setup takes three steps in order: register, validate, attach.

```python
key = client.beta.organization.external_keys.create(
    display_name="prod-key", geo="us",
    provider_config={"type": "aws", "kms_arn": "arn:aws:kms:..."},
)
client.beta.organization.external_keys.validate(key.id)
client.beta.organization.workspaces.update("wrkspc_...", external_key_id=key.id)
```

Registration takes a `display_name`, a `geo` and a `provider_config` holding the ARN in `kms_arn`. Validation takes the returned `key.id`. Attachment is an update to the workspace, which sets its `external_key_id`. On Claude Platform on AWS the procedure differs: the client is a different one, and no validate step exists.